An IT team may deploy a `managed-settings.json` file to developer machines and find that Claude Code disregards all of it. This happens when an Owner has also defined settings in the Claude Enterprise admin console. Claude Code looks at those server-managed settings first, and even one delivered key causes the device-level, endpoint-managed configuration to be skipped in full. The two use identical JSON and hold the same top priority, but their contents are never combined. The command that reveals which one is in effect is `/status`.